A developer building a research assistant for a publisher wants answers that point back to source documents. His organization has a legacy zero data retention (Legacy ZDR) arrangement, and he needs to know whether Citations on `/v1/messages` stays within it when paired with Claude Opus 5.6.

Anthropic's feature eligibility tables rate Claude API features for Legacy ZDR, Enterprise Frontier Safeguards ZDR (EFS ZDR, in beta) and HIPAA readiness. Every eligibility column uses three values: "Yes", "Yes (qualified)" and "No". Citations is marked "Yes" for ZDR, which means fully eligible.

The model matters as well. Claude Opus 5.6 is a Covered Model, one that requires 30-day retention unless the organization qualifies otherwise. For Legacy ZDR, a "Yes" applies to a Covered Model only if the organization qualifies to use that model under Legacy ZDR, so he checks that eligibility too.